**Credentials for the service account endpoints**

The Admin API's service account endpoints, which manage non-human members of a Claude Console organization, accept one credential only: an OAuth token with the `org:admin` scope. An Admin API key (`sk-ant-admin01-...`) is rejected there. An organization admin obtains the token with the `ant` CLI, and the Anthropic Python SDK (`anthropic>=1.1.0`) loads it by profile name for calls under `client.beta.organization.service_accounts`.

```bash
ant auth login --profile admin --scope org:admin
```

```python
client = anthropic.Anthropic(profile="admin")
```